Helen administers Claude for a regional retailer about to move Claude Desktop from a cloud provider to Claude Enterprise. She wants staff's recurring jobs to keep running on their own machines, and asking each person to handle it won't work, because Claude Desktop can move those jobs to the cloud without asking users.

The control is organization-wide, and timing matters. Before users first sign in to Claude Enterprise, Helen opens **Organization settings > Capabilities** and turns off the **Scheduled tasks** toggle. The trade-off is that members then can't use tasks that run in the cloud on a schedule or from a webhook, whether from Claude or Claude Code. If she turns the toggle off later instead, tasks that already moved stop running, and their copies on the computers stay paused.